Even reading assets in Zoom Workspaces has no unsuffixed OAuth scope: fetching one asset or all of them takes `workspace:read:asset:admin`. Deleting takes `workspace:delete:asset:admin`, editing takes `workspace:update:asset:admin`, and creating takes `workspace:write:asset:admin`. Four admin-only scopes therefore cover the five workspace asset endpoints in the granular-scopes reference of the Zoom plugin, a partner-built Claude plugin in Anthropic's knowledge-work-plugins repository.